Telling a rate limit error apart from an overloaded error is a typical need when a Claude API call fails in Java. The Claude Java SDK expresses these kinds as `ErrorType` values such as `RATE_LIMIT_ERROR` and `OVERLOADED_ERROR`. To obtain one, catch `AnthropicServiceException` around the request and unwrap the `Optional<ErrorType>` that comes from `e.errorType()`.

```java
try {
    client.messages().create(params);
} catch (AnthropicServiceException e) {
    Optional<ErrorType> errorType = e.errorType();
    errorType.ifPresent(type -> System.out.println("Request failed: " + type));
}
```